**Q: I'm poking around the Monte Carlo integration for Claude and wondering whether it has anything for use cases or for dashboards. What's there?**

It has both. The Monte Carlo MCP server, listed in the Claude marketplace as "Data & AI observability", is the integration that supplies Claude with tools for your Monte Carlo platform. Three of those tools concern use cases: getUseCases, getUseCaseTableSummary and getUseCaseTables. By their names, the first retrieves use cases, while the other two retrieve a table summary and the tables for a use case. For dashboards, the server offers createCustomDashboardWidget, whose name indicates that it creates a custom dashboard widget.